Samuel trains new staff at a hotel and is halfway through a guest-reply skill in Cowork. He asks whether Claude can already tune the summary that decides when the skill gets used, and whether that even runs without a browser.

The skill-creator skill in Anthropic's anthropics/claude-plugins-official repository calls this description optimization, handled by `run_loop.py` and `run_eval.py`. It says the step should work in Cowork just fine, because it uses `claude -p` via subprocess, not a browser. The loop is started like this:

```bash
python -m scripts.run_loop \
  --eval-set <path-to-trigger-eval.json> \
  --skill-path <path-to-skill> \
  --model <model-id-powering-this-session> \
  --max-iterations 5 \
  --verbose
```

Timing is the condition. Claude is told to save this step until the skill is fully finished and the user agrees it's in good shape, so Samuel's half-built skill waits.